**`hasTrustDialogAccepted` in `~/.claude.json`**

`projects["<path>"].hasTrustDialogAccepted` is the key that lets you trust an exact folder in Claude Code by hand. Set it to `true` in `~/.claude.json`. For `<path>`, use the repository root, or the folder itself when it's outside a repository. This serves project configuration that needs the exact folder trusted, such as a project subagent's frontmatter hooks.

```json
{
  "projects": {
    "<path>": {
      "hasTrustDialogAccepted": true
    }
  }
}
```